**Three checks before choosing browser use**

*Architecture decision pending. What availability limits does Claude's browser use tool have that could block us?*

Check the product surface, the model, and the platform.

The tool is used through the Messages API, by adding an entry of type `browser_toolset_20260801` to `tools`. Claude Managed Agents doesn't offer it.

Only select models support it, and a request naming an unsupported `model` fails with an `invalid_request_error` before Claude runs.

The supported list also varies by platform. Claude Opus 5.6, for example, supports browser use on the Claude API but isn't listed for Microsoft Foundry (hosted on Azure). Confirm the exact pairing of model and platform that you plan to deploy.